`client.Post(ctx, path, params, &result)` in the Anthropic Go SDK calls undocumented endpoints and accepts several types. For `params`, pass an `io.Reader`, a `[]byte`, an `encoding/json` serializable object, or a "...Params" struct defined in the library. For `result`, use a `[]byte`, an `*http.Response`, an `encoding/json` deserializable object, or a model defined in the library.

```go
var params map[string]any
var result *http.Response
err := client.Post(context.Background(), "/unspecified", params, &result)
```